Profiling, lever ranking and validation are each done twice when a project's Claude API key serves both live user requests and a job that runs every night. Merging the two into one cost-per-task average would produce a meaningless number, because they are different workloads regardless of the shared key. Claude API cost optimization calls each such workload a traffic class, and the classes are noted while the audit's scope is being set.